Offering Claude a forecast function means stating what it is called, what it does and which arguments it accepts. In JSON for the Claude Messages API, that becomes:

```json
{
  "name": "get_weather",
  "description": "Get the weather forecast for a city.",
  "input_schema": {
    "type": "object",
    "properties": { "city": { "type": "string" } },
    "required": ["city"]
  }
}
```

Here `properties` declares a string called `city`, and `required` makes it obligatory. The whole object is one tool definition, and it goes in the request's top-level `tools` array.